**Pointing Claude at a picture or document by its address**

An online furniture shop keeps product photos and assembly manuals on its website. Tomás, the shop's only developer, has a script that downloads each one before sending it to Claude, and he would rather hand over the web address.

The Anthropic Python SDK feature that fits is the URL source block, a block that gives an image or PDF by its URL. Version 0.48.0 (2025-02-27) added URL source blocks for images and PDFs.

His script runs on 0.40.0, which explains why photos and manuals already work while addresses do not. Image inputs in messages arrived in version 0.17.0 (2024-03-04), and PDF support came in version 0.38.0 (2024-11-01). Both are older than his installed version. Only URL sources are newer, so 0.48.0 is the version he has to reach.